# Post-upgrade audit: failures that make no noise on `anthropic` Python SDK 1.x

Most edits for `anthropic` Python SDK 1.x are mechanical, and a type checker flags nearly all of them. Tools that patch `httpx` need a manual audit, because the SDK now sends requests through the fork `httpx2`. Such tools keep importing without complaint and simply stop seeing the SDK's Claude API calls.

**Step 1: list what patches `httpx`.**

| Tool | Purpose | Needs `httpx2.alias_httpx()` run early |
|---|---|---|
| OpenTelemetry `HTTPXClientInstrumentor` | observes HTTP | yes |
| Sentry's `httpx` integration | observes HTTP | yes |
| `respx`, `pytest-httpx`, `vcrpy` | stub HTTP | yes |
| `httpx2.Client(transport=httpx2.MockTransport(handler))` | transport-level fake | no, the import swap is enough |

For the last row, confirm that the handler is typed `httpx2.Request -> httpx2.Response`.

**Step 2: add the alias for every "yes".** `httpx2.alias_httpx()` points `import httpx` at `httpx2` and `import httpcore` at `httpcore2`. It must execute before the patching tool or `httpx` is imported. Instrumentation calls for the top of the application's entry point. Tests call for an early pytest plugin, so that the alias precedes `respx`, `pytest-httpx` and the test modules. The call is for applications and stays off a library's import path.

**Step 3: read a `RuntimeError` as an ordering problem.** The alias raises it when `httpx` or `httpcore` was imported first. Move `import httpx2` and the call to the very first lines. Running the call twice is safe, since the repeat is a no-op.

**Step 4: reject package swaps.** A `*-httpx2` instrumentation package is not the fix, and any such name needs verifying as a real, populated release before it becomes a dependency.